A data analyst is handed a draft spec in which every request looks equally urgent and success is described only as "users like it." He needs a way to rank the work and to tell what should be measured soon after launch and what later.

The PRD (product requirements document) format of the write-spec skill in Anthropic's product-management plugin addresses both gaps. Requirements are sorted into three categories: Must-Have (P0), Nice-to-Have (P1) and Future Considerations (P2), and each comes with acceptance criteria. A P0 item is one the feature cannot ship without.

Success metrics are split in two. Leading indicators change quickly, while lagging indicators change over time, and the format calls for specific targets. Running `/write-spec` on the feature yields a document in this layout.